**Where a cargo registry token is safe from the sandbox**

Whether sandboxed commands on Windows can see a cargo registry token depends on the file holding it. A token placed in `config.toml` is exposed, because that file is readable. A token in `credentials.toml` or `credentials` is not, since those two files carry their own denies, and as a consequence cargo operations requiring the token fail in the sandbox. This split is how the profile read grant of the Anthropic Sandbox Runtime (srt, Windows alpha) treats the cargo home directory.